A translation marketplace has used Claude for a long time and has accumulated several workspaces. The developer wants to reuse them for the new safeguards offering and needs to sort out which ones qualify.

Three cases decide how Enterprise Frontier Safeguards (EFS) can be turned on in an existing workspace:

* **On Legacy zero data retention (Legacy ZDR):** EFS can't be turned on for it. The developer creates a new workspace instead.
* **Linked to one customer:** the separate rules for linked workspaces apply.
* **The Default Workspace:** the steps for turning on EFS in an existing workspace don't cover it.

Any other existing workspace can follow the standard steps. These are to check what turning on EFS changes, get customers' user profiles approved if the workspace carries traffic, and turn EFS on in the Claude Console or with the Admin API.